**Decision guide: writing a `predefined_agents` entry for subagents**

In the `anthropic_beta_agent` resource of the Anthropic Terraform provider (public beta), `multiagent.multiagent_20261001.subagents.enabled.predefined_agents` lists agents that a Claude Managed Agents agent can spawn as session threads. Each entry offers two optional nested attributes, `agent` and `self`, as do entries in the corresponding list under `workflows.enabled`.

**Choosing `self`.** This is an empty block, written `{ self = {} }`. It carries a warning: when someone replaces a `self` entry with another agent outside Terraform, the plan does not show the change.

**Choosing `agent`.** The block takes an optional `id` (String), the agent ID, and an optional `version` (Number), the specific agent version to use. The handling of `version` depends on the goal:

- *To use one particular version,* write its number. The lowest accepted value is 1.
- *To follow new versions,* set `version` to the referenced agent's own `version` attribute.
- *To hold the version that was latest when the agent was added,* leave `version` out. The omitted version stays there until the entry's `id` or its position in the list changes, at which point it moves to the latest.
- *Removing a `version` that was set* is not a way to upgrade, because removal keeps the current version.

The three `agent` forms look like this, given agent resources named `a`, `b` and `c`:

```terraform
predefined_agents = [
  { agent = { id = anthropic_beta_agent.a.id, version = 1 } },
  { agent = { id = anthropic_beta_agent.b.id, version = anthropic_beta_agent.b.version } },
  { agent = { id = anthropic_beta_agent.c.id } }
]
```